With `AskUserQuestion`, a question reaches the user together with concrete options to choose from, and the tool itself appends a free-text option. An "Other" choice should therefore not be written by hand. The `/claude-api hillclimb` workflow, which iteratively improves a Claude-powered app against a fixed eval, uses the tool for decisions in place of free-text prose. It is not always available, headless runs being an example, and the fallback then is one short question at a time.